**Q: A coworker says our company already has self-hosted Claude Managed Agents, but I can't see the docs pages for it. Do I need to apply separately?**

Access to self-hosted Claude Managed Agents is held by a Claude Console organization. If you belong to an organization that already has it, sign in to the Claude Console at https://platform.claude.com, switch to that organization, and then reload the page. Ask your coworker which organization holds the access, so that you switch to the right one.

If no organization you belong to has access yet, it has to be requested. The way to do that is to contact your Anthropic account team.